Resource exhaustion and denial of service are the threats behind one security recommendation for MCP tasks. Unbounded task creation can exhaust a receiver's resources, while heavy status polling or repeated listing requests can deny service. SEP-1686 (Tasks, created 2025-10-20), which records the experimental tasks feature of the `2025-11-25` Model Context Protocol specification, therefore says that receivers executing tasks SHOULD throttle those three activities, along with result retrieval attempts, by implementing rate limiting on each.